Colin runs Claude Code for a marketing agency's web team. He signed in with the company's Team account months ago, but his nightly jobs authenticate with an API key. He assumes the stored sign-in keeps installed add-ons from overruling his restrictions.

The protection he has in mind is Claude Code's built-in guard for mods, the installed add-ons that can approve calls through the `tool.check` event. The guard loads by default when at least one of these is present:

- managed settings
- a `managed-mcp.json` file
- a Team or Enterprise `/login` as the session's credential

The last condition depends on what the session actually uses. A session that runs on an API key or a long-lived `CLAUDE_CODE_OAUTH_TOKEN` instead isn't using that login, even when the login is stored. Colin's nightly jobs therefore need managed settings or a `managed-mcp.json` file for the guard to load by default.